**Anthropic's fix for suggestions in place of implementation**

Anthropic's guide "Best practices for prompt engineering for 2026," dated November 10, 2025, lists among its common prompt problems the case where an AI suggests changes when the user wanted them implemented. Its solution is to be explicit about the action. The guide's example is to write "Change this function" rather than "Can you suggest changes?"